# Timeline: The Opening of an alts-brief Run

The alts-brief skill in Anthropic's Claude for Financial Advisors plugin prepares a brief on a client's alternative investments ("alts"). Its instructions to Claude order the start of a run as follows.

**The request arrives.** It must contain a client or household name. It may also carry a fund or manager to focus on and an as-of/cutoff date for recent activity. If no date is given, the period runs from the last brief, or covers the trailing 12 months for a first brief.

**Claude announces the pull.** Before starting, it tells the advisor what it is gathering and why, so that a slow pull from several systems does not resemble a silent hang. It does not ask "should I start?" once the client and the level of entity (the grain) are known.

**The reads go out together.** Step 1 gathers the alts book, and Step 2 gathers the liquid book and the investment policy statement (IPS) picture. The two steps read different systems and share no state, so they run in parallel, and a missing source degrades only its own section. Each platform gets one subagent call, with the calls placed in a single message:

```
Agent(claude-for-financial-advisors:source-extract)
run_in_background: false
```

Step 1 covers iCapital, Addepar and CAIS. Step 2 covers Orion Connect and Envestnet, and its fields are also added to Addepar's read, since Addepar serves both steps.

**The results return.** Running in the foreground means each block comes back as its call's result within the same turn.

**Approval comes later.** The gates are the format conversion at the end and the /compliance recommendation.